The later-date exception applies when Anthropic has given a Claude Platform vendor a later date for a specific model. The vendor, whose customers apply to Anthropic for zero data retention (ZDR), then splits that model's traffic between a ZDR workspace and a 30-day retention workspace by that date instead. Using the model with ZDR sooner requires accepting the Platform Zero Data Retention terms. Any other models that the terms cover still need their traffic separated before acceptance.